**Which parts of a plugin does our customer-managed key actually encrypt?**

*We're a Claude Enterprise organization with a customer-managed encryption key. When we upload plugins through the Plugins API, what is covered by that key? Everything, or only the files?*

The key covers more than the files, but not every field. For each plugin version, the version's files are encrypted with your customer-managed encryption key, and so are five of the version's fields:

- `display_name`
- `description`
- `manifest_version`
- `release_notes`
- `components`

That list tells you what depends on the key. If the key becomes unavailable, these five fields come back as `null` in Plugins API reads and lists, and file downloads fail with `400`. The remaining fields are returned as usual.